**Can anybody in the world use Claude, or is it limited by country?**

It is limited by location. Claude can be accessed in a defined set of supported places, and the Claude Help Center publishes them in an article titled "Where can I access Claude?". That article names the locations one after another, in roughly alphabetical order, beginning with Albania and ending with Zimbabwe. The entries span the Americas, Europe, the Middle East, Asia, Africa and Oceania, and include large countries such as the United States, India, Brazil and Japan alongside very small states such as Monaco, Nauru and Vatican City. To find out whether you can use Claude where you are, look for your location by name in that Help Center article.